Requests from a customer whose Enterprise Frontier Safeguards (EFS) decision is still open don't belong in the workspace with EFS on. The platform holds them out of that workspace and checks the customer's user profile again later. If repeated checks show no change, the fix for an eligibility mark made under the zero data retention (ZDR) terms is the place to look. On the user profile, this undecided state appears as `pending` in `programs.efs.status`, or `Programs.Efs.Status` in C# and Go.